Ten skills in one Claude marketplace plugin address the sales side of a BigCommerce store. Some of the topics they cover concern the store itself: product pages, checkout drop-off, Multi-Storefront and conversion rate optimization (CRO). Others concern promotions and reaching shoppers: coupon profitability, gamified popups, exit-intent popups, embedded signup forms and email marketing. The plugin that holds these ten skills is BigCommerce Sales & CRO - Automations.app.